**Worked example: one session with the interface changes of Claude Code 2.1.271**

A developer upgrades to Claude Code 2.1.271, released September 14, 2026, and works through a morning task.

She starts Claude Code in the terminal and submits a prompt at once, but her project's SessionStart hook is slow. The spinner says that the hook is running and shows the elapsed time. That feedback was added in this version for four hook types: SessionStart, UserPromptSubmit, PreToolUse and SessionEnd. She decides to reword her request and presses Esc, which the release enabled for canceling a prompt that waits on a SessionStart hook.

Next she types `/config` while in fullscreen mode. She scrolls the settings list with the mouse wheel, sees the row under her pointer highlighted, and clicks a value to change it. The mouse support that the release added to this panel was for fullscreen mode.

While writing a multi-line prompt, she notices a `[⧉ …]` pill in the text. It stands for code that she selected in her IDE. Version 2.1.271 introduced this form of the indicator, which wraps along with the prompt text. The selection is unrelated to her question, so she deletes the pill with Backspace and the selection is left out.

Later she moves to the Claude Code extension for VS Code and turns off Attach Open File, another setting new in this version. The file in her editor stops being added to her messages. When she highlights a function and asks about it, that selected text is still attached.